**Q: My Ruby MCP server has nothing but tools, yet it tells clients it has prompts, resources and logging too. I thought the gem advertised only what I register. What did I miss?**

You need to set `capabilities` yourself. In the Model Context Protocol (MCP) Ruby SDK, the `capabilities` argument of `MCP::Server.new` tells clients what the server offers. If you leave it out, the gem advertises prompts, resources and logging as well as tools. A tools-only server should pass `capabilities: { tools: {} }` and list nothing else:

```ruby
server = MCP::Server.new(
  name: "weather",
  version: "1.0.0",
  tools: [GetAlerts, GetForecast],
  capabilities: { tools: {} }
)
```

Clients that connect to this weather server then see tools as its only capability.